**Worked Example: From Requirement to Production at JPMorganChase**

This walk-through follows one hypothetical requirement through the practices that Anthropic reported at JPMorganChase on November 9, 2026. The practices are Anthropic's account, and the ordering is for illustration.

1. **The requirement becomes backlog work.** A product team holds a new requirement. Anthropic said that such teams used Claude to turn requirements directly into engineering backlogs, the lists of work awaiting engineers. Other teams used Claude Code for program planning and for risk and controls assessments.

2. **An engineer works with Claude Code.** The session runs in a controlled environment such as Devspace, the containerized development platform that JPMorganChase operates on its own infrastructure. The purpose of this setup is to keep agents from direct access to employee credentials or internal systems.

3. **The change is tested.** Thousands of automated tests and approval gates check every change. Suppose the team belongs to Asset & Wealth Management. Anthropic reported that Claude Code had become part of that business's engineering workflow, and that its teams were moving faster while putting each change through more rigorous testing before it reached clients.

4. **The gate rules.** An automated gate returns a hard pass or a halt, and the pipeline enforces the answer. Claude cannot sign off on its own work.

5. **People answer for the result.** If the change goes to production, people at the firm stay accountable for it, as they do for every production change.